# Threat model: four ways a rollback can change who reaches what

This analysis covers self-hosted Claude Managed Agents with workload authorization grants (WAG, in beta). Under WAG, the server signs a grant, a short-lived JWT naming the agent, and exchanges it at an authorization server for an OAuth access token. A vault's `wag` credential names the MCP server that the token is for.

**Exposure 1: an agent token used as a grant.** Suppose the old release's `agent_identity.direct.audiences` contains an authorization server's issuer URL or its token endpoint. An MCP server could then offer an agent token to that authorization server as a grant. Control: keep both values, for every authorization server, out of that setting.

**Exposure 2: an old signing key or old access returns.** The files that belong to the older release can restore a signing key that was replaced and access that was taken away. Whoever holds the signing key can sign as any agent. Control: make the key change and the access removals again in those files, and do it before the old release starts.

**Exposure 3: calls under the wrong credential.** A restore can take away a `wag` credential. Sessions go on calling that MCP server, now with a different credential or without one.

**Exposure 4: grant-related hosts left on the old release's lists.** Control: the host of each `wag` credential and of each authorization server stays out of the old release's `mcp` lists and out of `CMA_MCP__ALLOWED_HOSTNAMES`. Another setting may list the same hosts and stop a server from starting. In that case, remove the hosts from that setting too, along with any entry that the removal leaves empty.